`bashEditDiffEnabled` is a Boolean Claude Code setting, requiring v2.1.269 or later, that decides whether Claude Code records which files in a Git repository changed while a Bash command ran. Recording has two results: the terminal shows the diff of those files after the command, and your PostToolUse Bash hooks receive the list of changed files. The list can include files the command never touched, since an edit made by another program or another Bash call during the run can be captured too.

```json
{
  "bashEditDiffEnabled": true
}
```